Changing `tunnel.tokenVersion` to any new value, then applying the change, restarts the pods of a Claude Enterprise MCP tunnel on Helm. It is the second step of replacing a leaked connect token when a secrets tool writes the token. In the first step, you keep the existing Kubernetes Secret, have the tool write the new token, and confirm that the Secret holds it. Never write the leaked token back. After the restart, wait until no old pod is left and each new pod is Ready.